**Ruby `extra_headers` and the key: which header name do I use?**

*I inherited a Ruby app with `extra_headers: {"x-api-key" => nil}` in one place and a key override in another. We're moving to Claude API `2026-10-21` and I'm not sure what survives.*

Both need to switch to `"authorization"`, the header in which the Ruby SDK now sends the API key. Setting `"x-api-key"` to `nil` no longer keeps the key off a request.

```ruby
# keep the key off this request
extra_headers: {"authorization" => nil}

# send another key with this request
extra_headers: {"authorization" => "Bearer #{other_key}"}
```

Check why the first one exists before editing. If it was there so that only an authentication token went out, delete it, because clearing `"authorization"` would remove the token.